**After a `str_replace`, how does Claude learn it worked? Which ID goes where?**

You tell Claude in a new Messages API request. Once your application has performed the text editor tool's edit, send the earlier messages, then Claude's assistant turn containing the `tool_use` block (its edit request), then a user message with a `tool_result` block. Copy the `id` of the `tool_use` block into the result's `tool_use_id`. A one-line confirmation is enough for `content`. In Python, the `messages` list ends like this:

```python
messages = [
    # Previous messages...
    {
        "role": "assistant",
        "content": [
            {
                "type": "tool_use",
                "id": "toolu_01PqRsTuVwXyZAbCdEfGh",
                "name": "str_replace_based_edit_tool",
                "input": {
                    "command": "str_replace",
                    "path": "primes.py",
                    "old_str": "    for num in range(2, limit + 1)",
                    "new_str": "    for num in range(2, limit + 1):",
                },
            },
        ],
    },
    {
        "role": "user",
        "content": [
            {
                "type": "tool_result",
                "tool_use_id": "toolu_01PqRsTuVwXyZAbCdEfGh",
                "content": "Successfully replaced text at exactly one location.",
            }
        ],
    },
]
```